**Q: I'm a paralegal checking a draft from the ip-legal takedown skill. What has to be in a DMCA counter-notice?**

The takedown skill in Anthropic's claude-for-legal ip-legal plugin lists four §512(g)(3) elements and says every one must be present:

1. The subscriber's signature, physical or electronic.
2. Identification of the removed material and its location before removal, meaning the URL where the content was.
3. A statement under penalty of perjury that the subscriber has a good faith belief the material was removed or disabled as a result of mistake or misidentification.
4. The subscriber's name, address and telephone number, together with consent to federal district court jurisdiction and acceptance of service of process.

The subscriber here is the party whose content the service provider took down.